**How to go from an unauthenticated request to an access token in the MCP SEP-985 flow**

These steps follow the client flow in SEP-985, a Model Context Protocol (MCP) proposal from 2025-07-16 that aligned OAuth 2.0 Protected Resource Metadata discovery with RFC 9728. The proposal is Final and historical, so check the current MCP specification and its changelog for binding requirements. Three parties take part: the client, the MCP server (the resource server), and the authorization server that issues tokens.

1. Send the MCP request to the MCP server without a token.
2. When the response is 401 Unauthorized, look for a WWW-Authenticate header.
3. If the header is present and includes the `resource_metadata` parameter, send a GET to the URL in that parameter. The response is the protected resource metadata.
4. If the header is absent, or it has no `resource_metadata` parameter, send `GET /.well-known/oauth-protected-resource` to the MCP server instead.
5. Should that probe find no metadata, either abort or use pre-configured values.
6. Read the authorization server URL from the metadata, validate the metadata, and build the authorization server metadata URL.
7. Send `GET /.well-known/oauth-authorization-server` to the authorization server, which returns its own metadata.
8. Run the OAuth 2.1 authorization flow, then send a token request to the authorization server and receive an access token.
9. Send the MCP request to the MCP server with the access token. Communication continues with the valid token.

The two well-known paths go to different parties. `/.well-known/oauth-protected-resource` is requested from the MCP server, while `/.well-known/oauth-authorization-server` is requested from the authorization server.